**Handover note: taking ownership of our Claude Enterprise MCP tunnels**

Welcome to the rotation. You are inheriting two deployments of the tunnel stack, meaning the Helm chart or Docker Compose deployment together with its proxy image and tunnel client image. Here is what you need in order to read their state.

Start with the Kubernetes deployment, which was installed with `helm`. This command prints its chart version:

```bash
helm list -n mcp-tunnel
```

Anthropic lists each release under its chart version, so that number is also the release name. The images carry their own version numbers. Release 3.0.0, dated December 15, 2026, came with `tunnel-gateway` at `v1.0.0` and `tunnel-client` at `v0.4.9`, so a client image with a 0.x version does not mean the install is behind.

The Linux host runs Docker Compose and needs a different method. Open the `.env` file in the deployment directory, read the image digests there, and find the release that lists the same digests.

Once you know the release, compare it with the support floor. Anthropic supports Helm chart 3.0.0 and anything later, along with the images that belong to those releases. The floor can rise, and Anthropic gives notice before raising it.

Another team may also hand you an older tunnel in claude.ai. Look at its page before planning any work. A **Beta** badge, the label **Beta token**, or the absence of a **Connect tokens** section each marks it as a research preview tunnel, and one sign is enough. For such a tunnel, read the "Upgrading from research preview" guidance first.